`cma-dispatcher preflight` checks a Kubernetes install of Claude Managed Agents sandboxes. It runs on your own machine with your kubeconfig, not inside the dispatcher's pod, because it reads templates, RuntimeClasses, StorageClasses, the namespace and the Deployment, kinds that the dispatcher's Role does not grant. It needs the same three variables as the environment Secret, and the base URL must be reachable from your machine. On `eks` or `generic`:

```sh
ANTHROPIC_ENVIRONMENT_KEY="$KEY" ANTHROPIC_ENVIRONMENT_ID="$ENV_ID" ANTHROPIC_BASE_URL="$BASE_URL" \
  cma-dispatcher preflight -namespace cma -skip-network-probe
```